**Finding out what a seller's company sells, in Common Room**

When a step depends on fit, positioning or the ICP (who the user's company sells to), Claude needs to know the business, and the Common Room plugin sets an order for learning it. `Me.company` comes first, with name, domains and summary. An empty result leads to an Organization lookup and then a web search. Asking the user is the last resort, limited to once per session. Plain lookups skip all of this. The contact-actions skill calls this information company context.